**Doesn't Anthropic host the files for the memory tool? I can't find a storage setting.**

You won't find one, because the Claude API's memory tool is a client-side tool: storage is controlled by your own implementation. The tool lets Claude keep files that persist between sessions, and the backend that holds those files is code you supply. Claude issues commands such as `create` or `view`, and your tool handler carries them out against the storage you chose.

You don't have to begin from nothing. The Python, TypeScript, Java and C# SDKs provide helper classes or functions for implementing the memory backend, so in any of those four languages, start with the SDK's helper.